The `pause_turn` continuation pattern is how an incomplete turn from Claude's Message Batches API gets finished. A batch result whose `stop_reason` is `"pause_turn"` marks a turn that did not complete. Submit the paused assistant content in a follow-up request, which may be another batch request or a synchronous one. There is one exception: a request that enabled Resumable Messages, a beta feature, is continued in a later batch.